**Q: Can Claude in Chrome put my metrics summary into Slack, or does it stop at writing it?**

It can post it. Once the summary is ready, ask Claude in Chrome to reformat it for the channel and send it directly to your team there. A full report with tables can be cut down to a few bullet points of highlights in the same request:

```text
This looks good. Can you turn it into a few bullet points and post it to #product-weekly in Slack? Just the highlights and anything that changed significantly.
```

That prompt gives Claude the format, the destination channel and what to keep. Pasting the summary into Slack yourself also remains an option.